The test request is part of Claude Platform's beta telemetry destinations API, alongside create, list, update and delete. A telemetry destination is what gets added for OpenTelemetry API tracing. The reference at `https://platform.claude.com/docs/en/api/beta/organization/telemetry_destinations.md` describes requests for the destinations themselves and for their workspaces, including every request field.